Each new season, an esports tournament organizer appends more bracket rules, tiebreak tables and scoring examples to the one file that instructs Claude. The developer wonders when it becomes too long and what should stay in it.

That file is the `SKILL.md` of an Agent Skill, and the number to watch is 500. For optimal performance, its body should stay under 500 lines, and content should be split into separate files as the body approaches that limit.

The approach is called progressive disclosure. `SKILL.md` works like the table of contents in an onboarding guide: it gives the overview and points Claude to detailed material as needed. The organizer keeps a short summary in `SKILL.md`, moves tiebreak tables and scoring examples into their own files, and references each one. Claude reads those additional files only when a task requires them.